`--max-turns` limits the number of agentic turns in a Claude Code run and is available in print mode only. Without the flag there is no limit.

```bash
claude -p --max-turns 3 "query"
```

One detail applies to runs that use `--input-format stream-json`: a message that is still queued when the limit ends a turn stays queued, then starts a new turn with its own limit.